The customer-research skill in Anthropic's customer-support plugin opens its workflow with a step called "Parse the Research Request". In it, Claude is told to identify which of four research types applies. A customer question is something a customer asked that needs an answer. An issue investigation gathers background on a reported problem. Account context is the history with a specific customer. Topic research covers a general subject relevant to support work, such as "Best practices for webhook retry logic".